When a scheduled alert in Zoom Team Chat should come from a bot and arrive as a message card, the work starts with a cron job (a scheduled task) that triggers, then requests a bot token, then sends the card. This order is the Chatbot API approach given by the team-chat skill of the Zoom plugin, a partner-built Claude plugin found in Anthropic's knowledge-work-plugins GitHub repository.